**Checklist before wiring Sign in with Claude into an app**

Work through these items before the first test sign-in.

- [ ] **The team knows the release status.** Signing in with Claude is a Beta Service, which means prerelease software. It comes under your agreement with Anthropic (the Commercial Terms of Service, for example) and the Service Specific Terms. It might not be suitable for production use, and endpoints, parameters and behavior can change while the beta lasts.
- [ ] **The team knows which algorithm will arrive.** Anthropic signs each ID token with ES256 or RS256 so that the app can tell a real token from a fake. Expect ES256 unless the app has been moved to RS256 in the Claude Console.
- [ ] **One verification route is chosen.** When the library expects a different algorithm from the one in the token's `alg` header, or when there is no library, take the earliest option that applies:
  1. The library or service expects RS256 but is able to verify ES256: configure it for ES256.
  2. It can't verify ES256: switch the app to RS256.
  3. No library selects the key for you: verify the signature yourself.
- [ ] **The ES256 setting is in the right place, if option 1 applies.** With `openid-client` v5, `id_token_signed_response_alg` goes in the client's metadata with the value `ES256`. With NextAuth.js v4, the same name and value go in the provider's `client` option.
- [ ] **Claim checks follow the signature check.** When the signature passes, the app goes on to check the claims in the ID token.